**When I edit one file of a skill and run `terraform apply`, what happens, and will my agent see the edit?**

The Anthropic Terraform provider publishes a fresh version of the `anthropic_skill` on any apply that changes one of its files. You can read the newest version from the resource's `latest_version_id` attribute.

Whether the agent picks it up depends on how the skill appears in the agent's `skills` argument. An `anthropic_beta_agent` that lists the skill with no `version` uses the latest one, so it gets your edit.

One file edit behaves differently. Changing the `name` in the `SKILL.md` frontmatter replaces the whole skill and deletes all its versions, and deletion protection has to be off before you do that.